**Containers and bubblewrap locations for the Claude Code sandbox**

To run Claude Code's Linux Bash sandbox inside an unprivileged container, use `sandbox.enableWeakerNestedSandbox`, which all four kinds of settings file accept. A different situation arises when the bubblewrap binary sits somewhere that is not on `PATH`. Directing the sandbox to it takes `sandbox.bwrapPath`, a key reserved for organization-deployed managed settings and unavailable in user, project or local files.